Every long-term bearer token (Amazon Bedrock API key) generated in the Amazon Bedrock console comes with a newly created IAM user. That behavior decides where a policy denying such tokens should go. On a single IAM user, the policy covers that user's tokens and misses the ones the console produces afterward. Reaching every IAM user in the account, including users created later, calls for attaching it to the member account in AWS Organizations as a service control policy (SCP). Either way it stops long-term tokens from being used, while generating them is controlled by other policies.